Disable API Key and Enable API Key are a pair of Claude API endpoints that switch an organization's API key off and on. Disable API Key turns a key off until it is enabled again. Enable API Key turns a disabled key back on. Both use POST with the key's ID in the path:

```
POST /v1/organizations/api_keys/{api_key_id}/disable
POST /v1/organizations/api_keys/{api_key_id}/enable
```